The bridge in the Linear × Claude Managed Agents quickstart (anthropics/claude-quickstarts) is the service that sits between Linear's Agent Platform and Anthropic's Managed Agents. It holds both sets of keys and translates in two directions. On the way in, a Linear @mention becomes a `user.message`. On the way out, a session going idle becomes a Linear comment. The quickstart's setup guide describes the bridge as mandatory "today", because the two platforms don't share a wire format or credentials.